**Tool names for analysis, maps and workflows in Claude**

For map work, Claude has two tools whose names refer to maps, `create_map` and `read_maps`. Three more refer to workflows: `create_workflow`, `read_workflows` and `read_workflow_components`. Spatial analysis is represented by `geocode`, `calculate_isolines` and `calculate_od_matrix`. All eight names appear under "Tools" on the Claude marketplace page for CARTO, which is presented there as "The Agentic GIS Platform".